**`CLAUDE_CODE_ENABLE_TODO_TOOLS`**

`CLAUDE_CODE_ENABLE_TODO_TOOLS=1` turns on Claude Code's task-tracking tools for models that are not offered them by default. Version 2.1.268 (September 10, 2026) changed those tools, namely TaskCreate, TaskGet, TaskUpdate, TaskList and TodoWrite, to be offered only on Claude 3.x, Opus 4.0–4.7, Sonnet 4.0–4.6 and Haiku 4.5. On any other model, this value had to be set:

```
CLAUDE_CODE_ENABLE_TODO_TOOLS=1
```